**Q: I heard `/claim-chart` in the litigation-legal plugin puts an apostrophe in front of some cell values. That's only for cells that begin with an equals sign, correct?**

The rule is broader than that. The skill, from the anthropics/claude-for-legal repository, tells Claude to apply what it calls apostrophe-prefix neutralization before writing any cell value that starts with one of six characters:

- `=`
- `+`
- `-`
- `@`
- a tab
- a carriage return (CR)

The instruction sits in the mapping step, where elements are matched against the target. A cell value that opens with a hyphen or an at sign gets the prefix just as one opening with `=` does.